Refused sessions or missing subagents after redeploying an older self-hosted Claude Managed Agents release can come from an agent setting left over from 0.20.0. Prevent this before shutting 0.20.0 down. Agents that have subagents should have their `multiagent` type set to `coordinator`, and agents without any should lose the `multiagent` setting altogether. The agents that need the edit are the ones whose type is `multiagent_20261001`.